An elementary school teacher named Aaliyah keeps a sticky note on her monitor reminding her to review the day's lesson after dismissal. Bus duty and parent conversations usually win, and the note stays where it is. She wants the review to happen without her starting it each afternoon.

The Claude for Teachers workflow "Every Day at Four" shows an elementary school teacher solving this. A single spoken brief, meaning instructions said aloud once, sets the routine. From then on, Claude runs it every school day at four. Aaliyah could say: "Every school day at four, read today's lesson from my TeachFX recording, tell me what worked and what to adjust, and draft tomorrow's plan with supports for English language learners." Claude for Teachers is free for verified US K-12 educators.